**Q: My Cardputer-Adv is set up already. What kinds of requests is the cardputer-buddy skill supposed to handle, and what do I say to bring it up?**

Four tasks are in scope for cardputer-buddy, a skill in the cwc-makers plugin from Anthropic's claude-plugins-official repository:

- adding a new app to the Cardputer-Adv
- pushing a single changed `.py` file without re-flashing
- watching the device's serial logs
- running a one-shot REPL command on the device

The skill's description lists its triggers as "add an app", "push to the cardputer", "tail the device" and "run on the device". Follow-up work after `/maker-setup`, the plugin's slash command that clones the repo and runs full onboarding, is also a listed trigger. According to the plugin's README, the skill can be invoked directly as `/cardputer-buddy` too.